**Q: What are the lists below the floor map in the `daily-production-report` output?**

In the Claude for Manufacturing plugin, that skill prints four lists under the floor schematic, the redrawn map of the plant floor with each machine's numbers in place. Every list carries its count.

1. Not on the floor plan: assets in the data that have no machine on the drawing.
2. On the plan with no data.
3. OEE not computable: machines whose overall equipment effectiveness could not be worked out, with the reason given.
4. Mapping not confirmed: machines whose match to a data asset the user has not confirmed.

Printing the lists is the last step of each run's floor view, after the schematic is drawn.